A regional sales manager wants to pilot automated account research, and her vice president asks which numbers on the dashboard ought to move if it works.

Tome's experience offers a list. Anthropic's case study says that by automating the research process with Claude, Tome's AI sales assistant enables reps to engage accounts faster. Tome executive Sarin Devraj named the immediate benefit: "Time savings is huge." Tome expected to improve key sales metrics like emails sent, calls made and conversion rates. That statement was framed as an expectation on Tome's part, so the manager should present those three metrics as what Tome anticipated improving. They cover both activity, in emails and calls, and results, in conversion.